**Q: A general tip says one thing about speeding up Claude and a specific tuning method says the opposite. Neither gives numbers. Who do I believe?**

Your eval. When general advice and a specific method point in different directions, note the disagreement and let a test on your own workload settle it.

The missing numbers are expected. For a Claude API latency lever, only the direction of the effect is known in advance, not its size. The seconds saved depend on the model, the workload, traffic load, time of day and the network. Prompt caching is an example: a cache read lowers time to first token, yet the gain can be too small to measure on a short prompt and large on a long one.